The maker of a brewery recipe calculator wants light reasoning for unit conversions and heavier reasoning for reformulating a batch, all in one chat on Amazon Bedrock. He has not yet chosen a model or a way of calling Bedrock.

Per-message `effort`, a beta set in a system message's `output_config`, does this, and Bedrock keeps two model lists for it:

- **Claude in Amazon Bedrock:** Claude Fable 5.1, Mythos 5.1 and Opus 5.5.
- **Bedrock InvokeModel API:** Claude Opus 5.6, Sonnet 5.6, Fable 5.2, Mythos 5.2, Fable 5.1 and Opus 5.5.

Only Claude Fable 5.1 and Claude Opus 5.5 appear on both, while Claude Mythos 5.1 is missing from the InvokeModel list. With InvokeModel, the beta value goes in the request body's `anthropic_beta` array:

```json
{
  "anthropic_beta": ["mid-conversation-output-config-2026-07-01"]
}
```